**What are the actual steps for testing whether AI can take over a report I run every quarter?**

Claude Academy's Claude 101 course calls this the delegation diligence loop, a way of testing AI against analysis you've already done. It runs in this order:

1. Identify the specific analytical task you want to delegate, and be precise about what you need.
2. Find past data where you already completed that analysis.
3. Work with the AI to reproduce what you did.
4. Evaluate the results systematically.
5. Identify the gaps, refine your delegation, and test again.

For a quarterly report, last quarter's data is a natural starting point, since you know what your own analysis showed.